**Fields of a client tool definition in the Claude Messages API**

A client tool definition is an entry in the `tools` array of a Claude Messages API request for a tool that the developer runs. It includes three fields. `name` is the tool's name. `description` explains the tool, and although it is optional, it is strongly recommended. `input_schema` is a JSON schema for the `input` that the model will produce in `tool_use` blocks.

```json
[
  {
    "name": "get_stock_price",
    "description": "Get the current stock price for a given ticker symbol.",
    "input_schema": {
      "type": "object",
      "properties": {
        "ticker": {
          "type": "string",
          "description": "The stock ticker symbol, e.g. AAPL for Apple Inc."
        }
      },
      "required": ["ticker"]
    }
  }
]
```